An admin at a sports-statistics startup edits Claude's permitted networks in the settings page while a teammate's script is mid-run. The script gets a 409, retries the identical request ten times, and fails ten times.

The Admin API's IP allowlist endpoints (beta, header `admin-ip-allowlist-2026-10-22`) have two different 409 codes in `error.details.error_code`, and only one is fixed by resending.

`ip_allowlist_busy` means another change to the organization was in progress. Waiting a few seconds and sending the request again is correct.

`ip_allowlist_version_mismatch` means the `ip_ranges_version` sent no longer matches the stored list. The script has to read again, reapply its change and resend, as in this Python SDK code:

```python
current = client.beta.organization.ip_allowlist.retrieve()

client.beta.organization.ip_allowlist.update(
    ip_ranges=[*current.ip_ranges, "2001:db8::/48"],
    ip_ranges_version=current.ip_ranges_version,
)
```

Building on the fresh read preserves the admin's edit.